A developer on a farm-sensor dashboard started a background process on a remote server to run his agent's commands. Before sending real work, he wants proof that it actually reached Anthropic. Sending a test job and waiting tells him little if nothing happens.

Self-hosted sandboxes in Claude Managed Agents (beta) expose queue stats for this. The process is an environment worker, and the stats for its environment include `workers_polling`. He runs the check from his own machine, with `ANTHROPIC_API_KEY` set to his Claude API key, not the environment key that the worker uses. In the Python SDK, with `environment_id` holding the environment ID:

```python
client = anthropic.Anthropic()

stats = client.beta.environments.work.stats(environment_id)
print(f"workers_polling={stats.workers_polling}")
```

A value of 1 or more confirms that a worker is connected. The direct check is useful because a session sent with no worker connected stays queued rather than failing.